During code review of a Claude API prompt cache warm-up, five questions cover every rejected combination. Is the call placed inside a Message Batches request? Does it set `tool_choice` to `{"type":"any"}` or `{"type":"tool"}`? Is `output_config.format` present? Is `stream: true` on? Does it turn on extended thinking with `thinking.type: "enabled"`, which only Claude 4.6 and earlier models and Claude Mythos Preview accept? A yes to any of them means an `invalid_request_error`, because none of these can be combined with the value that makes the call a pre-warm, `max_tokens: 0`.